**Where should a new agent be built on Claude Platform?**

*Q: I've always assumed that building an agent means writing my own loop on the Messages API. Is that still the normal starting point?*

No, the default for an agent is Claude Managed Agents. When the thing you are building on Claude Platform is an agent, begin with Managed Agents as your surface, meaning the part of the platform you build on, rather than reaching first for the Messages API.

Treat it as a default and not as a requirement. Managed Agents is in beta, it needs files uploaded or a GitHub repository mounted, and it may not be offered on the platform you use. Check those points before you commit the design.